Setting one rule for all of a remote managed MCP server's write and delete tools at once is possible in Claude Desktop on 3P, with Claude Desktop 19.28495.1 or later. The administrator chooses **allow**, **ask**, or **blocked** for a whole group, and each tool that the server lists at that time gets its own `toolPolicy` permission row. The groups, based on the server's own markings, are **Read-only tools**, **Write/delete tools**, and **Other tools**. They appear after clicking **Test this connection** in the in-app configuration window.